A developer is adding a new kind of shop to Anthropic's commerce-agents repository and needs an interface element that only this shop uses. She wonders whether to edit the shared agent code.

The repository's `CLAUDE.md` says that the core is domain-neutral. A vertical, meaning one of the domain-specific examples under `examples/<vertical>/`, adds UI through `PresentationExtension` and keeps the rest to itself. Her element goes in through that extension, and her other shop-specific code stays in the vertical.

A companion rule covers code that is general. Each mechanism is defined once, either in `commerce_common` (what both roles share) or in a role core (the shopping or merchant core package). It is then shared by all three paths: the Messages API, the Claude Agent SDK and Managed Agents. A mechanism is not written again for each path.